Priya runs a small pool of Linux hosts for her team's Claude Code cloud sessions. Now and then a repository finishes cloning, the Claude process never comes up, and the slot sits occupied. She wants those slots freed automatically.

The Claude Code self-hosted runner, in public beta on Team and Enterprise plans, handles this with `--startup-timeout-min <n>`. The runner releases a session's slot when its child process hasn't initialized within `<n>` minutes after cloning. The default is 15, and `0` disables the timeout.

```
claude self-hosted-runner --startup-timeout-min 10
```

If a turn starts before the child initializes, the session holds its slot until `<n>` minutes go by without a line on the child's activity channel. The paired variable, `SELF_HOSTED_RUNNER_STARTUP_TIMEOUT_MS`, is in milliseconds, so a value of `15` there means 15 milliseconds.